Presenters using a slide-deck builder watch slides fill in while Claude Opus 4.5 calls the app's own "add slide" tool. One opt-in header switched that behavior on for everything, and a hand-written regular expression pulls titles out of the tool's arguments.

The feature is fine-grained tool streaming. When code moves from Claude Opus 4.5 or earlier to Claude Fable 5.2, it is turned on for each user-defined tool that needs it, so the developer enables it on the slide tool specifically. Three beta headers come out of the request:

- `fine-grained-tool-streaming-2025-05-14`
- `effort-2025-11-24`
- `interleaved-thinking-2025-05-14`

The regular expression goes as well. Tool input should be parsed with a standard JSON parser. The step groups for Claude Opus 4.6 or earlier and Claude Opus 4.7 or earlier also cover this app.